Amara writes software for a warehouse. She wants Claude to look up stock levels through her own code, and her workaround is to search Claude's replies for phrases such as "check inventory" and then run a query by hand-written rules. The module to study is "Tool use with Claude" in the Claude Academy course "Building with the Claude API". It covers tool functions, tool schemas, handling message blocks and sending tool results, which are the topics nearest her stock lookup. It then moves to multi-turn conversations with tools, using multiple tools and fine-grained tool calling, followed by lessons on the text edit tool and the web search tool. Amara can start at Introducing tool use and Project overview on academy.claude.com, take the lessons in sequence, and end with the Quiz on tool use with Claude.